**Reference: where each earlier document goes in Skill 8**

Skill 8 (Integration and Synthesis) of the Bio-Research plugin's scientific-problem-selection skill begins by collecting the documents from Skills 1 to 7. It reuses them in a five-part narrative arc (Setting, Problem Statement, Your Approach, Strategy, Why You) and in a five-section integration document (Problem Selection Rationale, Risk Management, Execution Strategy, Communication Plan, Career Alignment).

| Skill | Document | Narrative arc | Integration document |
|---|---|---|---|
| 1 | Problem Ideation Document | Problem framing; novelty in Your Approach | Problem Selection Rationale |
| 2 | Risk Assessment Matrix | Risk mitigation in Strategy | Assumption analysis table in Risk Management |
| 3 | Impact Assessment Document | Optimization function in Your Approach | Problem Selection Rationale (why the problem matters) |
| 4 | Parameter Strategy Document | Fixed vs. floating parameters in Strategy | Execution Strategy |
| 5 | Decision Tree Map | Decision points in Strategy | Decision tree navigation plan in Execution Strategy |
| 6 | Adversity Playbook | Contingencies in Strategy | Adversity response protocols in Execution Strategy |

Skill 7's Problem Inversion Analysis is gathered only if applicable.

Some content is listed without a skill number. Setting covers what is known, the gap or opportunity and why it matters, while Why You covers competitive advantage, lab expertise, passion and alignment, timeline and resources. Risk Management also holds go/no-go experiments, checkpoints and mitigation strategies. Execution Strategy adds a project ensemble of alternative paths, and Career Alignment addresses trajectory, skills, network and next steps.

Four items continue as Living Documents: the decision tree (updated regularly), risk assessment (reviewed quarterly), adversity playbook (consulted in a crisis) and parameter strategy (revisited if stuck).